**Sending a string so that Claude can quote it**

When a store's returns policy sits in a Python string named `returns_policy` and the app wants Claude's answers to quote it, the string goes in the `data` field of a plain-text source. A name for the policy, which will appear in every citation, goes in `title`. Adding the `citations` entry requests the quotes. In the Claude API, the structure that holds all of this is a document block:

```python
{"type": "document",
 "source": {"type": "text", "media_type": "text/plain", "data": returns_policy},
 "title": "Returns policy",
 "citations": {"enabled": True}}
```